Marisol runs operations at a small architecture firm. She keeps a Claude project full of house style notes and building checklists, and she has been emailing those files to each new colleague so they can rebuild the same setup by hand.

Project visibility and sharing in Claude replace that routine. These features control who in an organization can view and use a project, and they are available to users on Team or Enterprise plans, so the firm's plan is the first thing for Marisol to check.

A second condition applies if she wants everyone to have the project. A public project is one that everyone in the organization can view and use, and that choice assumes public projects are enabled for the organization, because they can be disabled. A private project works differently: only invited members can view and use it.